Two people maintain a car-parts lookup agent: one edits the sites its search tool may use, and the other edits the hosts its environment may reach. After the first adds a supplier, new sessions refuse to start.

The lists have drifted apart. Under a Claude Managed Agents rule from October 7, 2026, creating a session with `limited` networking fails with a 400 error when an enabled web tool's `allowed_domains` has an entry that is not within the environment's `allowed_hosts`. A session update that adds such an entry fails in the same way. The web tools are `web_search` and `web_fetch`.

Either edit clears the error. The team can add the supplier's host to `allowed_hosts`, which also opens it to the sandbox, or remove the entry from `allowed_domains`.